**If I pause Inference hooks for an hour to migrate our server, does Anthropic notice it's healthy and resume checking?**

It won't resume without you. To pause Claude Enterprise Inference hooks, turn **Enforce verdicts** off on the Inference hooks settings page. Within about a minute, all checks stop and nothing more is sent to your AI security server, while requests already in flight complete under the old setting. The settings page remains available during the migration.

Automatic recovery is a feature of circuit breaker trips, where sustained server failures stop enforcement. A pause that you start is different: enforcement stays off, and nothing is inspected, until you turn **Enforce verdicts** on again. Put that step at the end of your migration checklist.